Grace leads a small team, and a contractor has sent her a folder that customizes Claude Code. She would like to know what Claude Code makes of it before any of the contractor's code executes on her laptop.

The folder is a mod, a Claude Code plugin with a manifest and a hooks module, the JavaScript or TypeScript file whose functions run on events (v2.1.287 or later). The shell command `claude plugin validate` fits her need: it shows a mod the way Claude Code sees it, without running the mod's code and without starting a session. She points it at the mod's directory:

```bash
claude plugin validate ./first-mod
```

The command checks the manifest. It then applies to the hooks module's source the same static analysis that Claude Code performs when it loads a mod. A mod that passes gets the line `✔ Validation passed` in the output.